**Q: Does Claude Tag's self-hosted Agent Proxy just tunnel traffic to the Anthropic API, or can it see inside?**

By default, it sees inside. The proxy, which is in public beta and runs in your network for sessions in a self-hosted environment, decrypts connections to the Anthropic API. Those connections carry model calls, claude.ai connector calls, and the session's transcript.

It also handles credentials. The proxy keeps in memory the runner and session tokens that the Anthropic API accepts directly. Runners are what run sessions inside your network, and the proxy sees the secret each one starts with, either the environment secret or an on-demand runner's single-use secret. It sends that secret to Anthropic to check it.